**Judging the result of an MCP Inspector load test**

The outcome of an MCP Inspector load test can be judged in two ways: against thresholds or against a baseline. For a baseline comparison, the flags are `--load-baseline` and `--load-max-regression`. For thresholds, error rate has `--load-max-error-rate`, throughput has `--load-min-throughput`, and the p50, p95 and p99 latency percentiles have `--load-max-p50`, `--load-max-p95` and `--load-max-p99`. They apply only to commands that include `--load`.